Running a small online tea business, Hiro has no programmer on staff. He would like to describe in ordinary sentences what should happen between his store, his inventory app and his email tool, and he also wants assurance that doing so keeps controls in place.

Celigo makes a promise along these lines for its connector in the Claude marketplace. According to Celigo, users can build and manage automations across their business applications using natural language commands, meaning everyday phrasing, "all without compromising on security or governance." This is Celigo's claim about its integrator.io platform. The connector's tools include list_guardrails and list_audit_log_entries. Hiro gets started by choosing "Add to Claude" on the Celigo listing at claude.com.